**Two apps, gem 1.x and gem 2.0.0: same Claude API version?**

*One of our Ruby services is still on a 1.x release of `anthropic`, and the other is on 2.0.0. I thought that all requests simply hit the newest API version.*

They don't. Every request to the Claude API uses an API version, and the Anthropic Ruby SDK ties it to the SDK's major version: requests use the API version that was current when that major version was released.

Version 2.0.0 is the first to use `2026-10-21`, so only your second service is on it. The 1.x service stays on the API version that was current at its own major version's release. To move it to a new API version, upgrade the gem to a new major version.